What kind of edit broke a replayed Claude thinking block, and where in the request does the change begin? The "why:" line printed by `drop_block_probe.py`, the preserved-thinking replay script, offers hints on both questions, although a `--stream` run may print no such line. The kind of edit is described in the vocabulary that `prefix_diff.py` uses for request diffs and comes from `pattern`. The first changed path comes from `changed_validated`. Both belong to `anthropic-thinking-prefix-mismatch`, a Claude API response header that Anthropic has not published and that code must not rely on.